A film-production scheduler written in Java lets Claude check the forecast for shooting locations. After a change to its `GetWeather` class, the derived JSON schema contains a `default` keyword, and building the request now throws an `IllegalArgumentException`. The developer is tempted to strip the keyword out just to get past the error.

The exception comes from the Anthropic Java SDK, whose beta `MessageCreateParams` builder checks a class-based tool's schema locally inside `addTool()`. That check rejects `default` and differs from the API's supported subset of JSON Schema. Passing `JsonSchemaLocalValidation.NO` as a second argument skips it for that one tool:

```java
import com.anthropic.core.JsonSchemaLocalValidation;
import com.anthropic.models.beta.messages.MessageCreateParams;
import com.anthropic.models.messages.Model;

MessageCreateParams.Builder createParamsBuilder = MessageCreateParams.builder()
    .model(Model.CLAUDE_OPUS_5_6)
    .maxTokens(2048)
    .addTool(GetWeather.class, JsonSchemaLocalValidation.NO)
    .addUserMessage("What's the temperature in New York?");
```

The schema does not go unchecked: validating it becomes the Claude API's job. Tools added without the second argument keep the local check.